A developer who wants a custom web interface around a real Zoom meeting should not be sent to the Zoom Video SDK, according to the partner-built Zoom plugin for Claude. The plugin's guidance allows that route only when the user is building a non-meeting custom session product. For the real-meeting case, the skill that names itself the correct web choice is `zoom-meeting-sdk-web-component-view`, which covers Zoom Meeting SDK Web Component View.